`BetaManagedAgentsAgentToolsetDefaultConfigParams` carries the default settings of the agent toolset in Claude Managed Agents (beta). Its builder method `.permissionPolicy(...)` accepts the `auto` policy, which is built with no arguments at all:

```java
var defaults = BetaManagedAgentsAgentToolsetDefaultConfigParams.builder()
    .permissionPolicy(BetaManagedAgentsAutoPolicy.builder().build())
    .build();
```

This code needs Java SDK 2.63.0 or newer. With `auto` as the default, a tool call can wait for approval; the session's event loop should answer `deny` when the run is unattended and must never answer `allow` across the board.